Scope is the first of the ordered checks in the fictional card-declines triage reference in anthropics/oncall-kit. It tells the responder to use `metrics` to break the decline rate down by processor, by card network and by region, and to ask whether one slice is affected or all of them. The reference attaches a rough rule: "one processor ≈ upstream; all ≈ us". A spike confined to a single processor suggests an upstream problem, while a spike everywhere suggests the shop's own systems.